Two parts of the escalation brief template in Anthropic's customer-escalation skill (customer-support plugin) describe the customer side of an issue. Impact records the customers affected, the workflow impact, revenue at risk if applicable, and time in queue. Customer Communication records the last update to the customer, what the customer expects and by when, and the escalation risk:

```
### Customer Communication
- **Last update to customer:** [Date and what was communicated]
- **Customer expectation:** [What they're expecting and by when]
- **Escalation risk:** [Will they escalate further if not resolved by X?]
```